**I deleted a credential from our Claude Tag Bundle, so that secret is dead everywhere now, isn't it?**

No. Deleting the credential does not revoke the secret at the service. The Delete Bundle Credential endpoint in Anthropic's beta organization API is:

```
DELETE /v1/organizations/claude_tag/bundles/{bundle_id}/credentials/{credential_id}
```

This call removes the credential and the access to hosts that it gave. Claude Tag stops sending the credential within about a minute, so the effect may not be instant. The deletion cannot be undone. If you want the secret itself to stop working, revoking it at the service is a separate step.